An endpoint value placed in the `env` block of server-managed settings doesn't always work as a pin, the fixed value that a redirected Claude Code session must match. It counts when server-managed settings are the only place the provider list is set. Once an administrator source on the machine (an MDM policy or managed settings file) sets a list, Claude Code looks for pins only in `env` blocks from the machine's own administrator sources. The list in question is the managed `allowedProviders` setting, which needs v2.1.285 or later.